Copy Any Design, the WeInc plugin that rebuilds a website's design for a Claude user, answers a request with a preview link delivered in the chat. WeInc gives two figures for the wait: the link arrives in under a minute, and it usually comes back within half a minute.